An audiobook studio's assistant does two kinds of work: Claude runs a tagging utility from the shell and edits chapter lists. The developer has started writing separate failure handling for each, and both versions end the job when something goes wrong.

One format serves the Claude API bash tool (`bash_20250124`) and text editor tool (`text_editor_20250728`) alike. On an error, the application returns a `tool_result` marked as failed:

```json
{"type": "tool_result", "tool_use_id": "...", "content": "<error text>", "is_error": true}
```

`tool_use_id` ties the result to the call that failed, `content` holds the error text, and `"is_error": true` flags it as a failure so that Claude can recover. Both tools are executed by the application's code, so a single helper there can build this block for a rejected command, a missing chapter file or a `str_replace` that matched nothing.